**Migration checklist: latency when a hand-written Claude agent moves to a framework**

A team replacing its own Claude API agent loop with the Agent SDK or Managed Agents should revisit how it measures and tunes waiting time. Work through these items around the move.

- [ ] **Sort the levers by owner.** A lever is any setting or design choice that can shorten the wait. These frameworks set many levers themselves, so some that your loop handled may no longer be in your code's hands. Write down which ones remain yours.
- [ ] **Note the platform.** Which levers exist at all varies from one platform to another.
- [ ] **Put the stopwatch around the task.** An agent's users wait for the entire job: each model call in the loop and whatever occurs between calls. The duration of a single response understates that wait.
- [ ] **Account for time outside the model.** List tool execution, network time, queues, compactions, rate-limit retries and your application's own processing. Together they form the "everything else" part of task time, and reducing it is one way to finish sooner.
- [ ] **Expect loop changes to cut both ways.** Altering how the agent loop runs may remove seconds or add them. No latency change comes free of risk.
- [ ] **Have an eval ready.** An eval checks that answer quality held after a change. A project without one can get one built with `/claude-api build-eval`. Until an eval exists, treat changes as proposals and label timings "quality not checked".
- [ ] **Time old and new side by side.** Run both on the same tasks from the same client in one run, because latency varies with traffic load and time of day.